**I wrote this Agent Skill myself, so it's trusted. It fetches a config file from a partner's URL when it runs in Claude Code. Anything left to worry about?**

Yes, the fetch itself. Authorship tells you the Skill's own files are trustworthy, but you don't control what the partner's URL returns. Agent Skills that pull data from external URLs pose a particular risk, because the fetched content might contain malicious instructions.

The risk also shifts over time. Even a trustworthy Skill can be compromised if its external dependencies change, so a config file that is harmless today may not stay that way. This matters in Claude Code, where Skills have the same network access as any other program on your computer.